**The classifier in Claude Code's auto mode**

Auto mode, the Claude Code permissions mode that Anthropic introduced on March 24, 2026, relies on a classifier that reviews each tool call before it runs. The classifier checks for potentially destructive actions. Anthropic's examples of such actions are mass deleting files, sensitive data exfiltration, and malicious code execution. This review is the safeguard that operates while Claude makes permission decisions on the user's behalf.